**Q: MCP Tunnels in TypeScript: what's the minimum SDK version?**

Use 0.112.0 or later. Version 0.112.0 of the Anthropic TypeScript SDK, released on 2026-07-16, added support for MCP Tunnels, where MCP stands for Model Context Protocol. That was the only feature listed for the release.

A newer version is worth considering if you create tunnels from code. Version 0.130.0 (2026-09-30), which described MCP tunnels as a beta, added a read-only `transport` object to the Tunnel and began returning the one-time relay `token` in the create response.